**Logging without naming each tool**

A computer science student is building a homework project with the Claude Agent SDK and wants to print a line before the agent uses any tool, to understand how it works through a task. He started typing out a long pattern containing every tool name he could remember.

He doesn't need that pattern. In the SDK, a hook is a callback that runs on an agent event, and the matcher, which filters by things like tool name, is optional. Omitting it triggers the callback without filtering by tool name. On `PreToolUse`, the event before a tool call, the Python form is:

```python
options = ClaudeAgentOptions(
    hooks={"PreToolUse": [HookMatcher(hooks=[global_logger])]}
)
```

In TypeScript:

```typescript
const options = {
  hooks: {
    PreToolUse: [{ hooks: [globalLogger] }]
  }
};
```

`global_logger` and `globalLogger` stand for the callback he defines. After printing, it can return `{}` so that normal permissions apply.